**Can I manage every Claude Tag Bundle from code? I'd like to automate credential changes on the one our on-call setup attached.**

No, and that Bundle is one of the exceptions. A Claude Tag Bundle can hold credentials that let Claude work with outside services from Slack, and the Claude Tag API (beta, Claude Enterprise organizations only) lets your systems manage them. Certain Bundles, however, can be changed only in claude.ai. The Bundle that an on-call setup attaches belongs to that group, so the API can't change it even with a key that has the `write:claude_tag` scope. Make those changes in claude.ai and leave that Bundle out of your automated updates.